**Why would two Go dependencies behave differently in the same restricted sandbox? One from `golang.org` downloads fine, while one from a small vanity domain doesn't.**

The module's host decides it. In a `limited` Claude Managed Agents (beta) sandbox, `proxy.golang.org` and `sum.golang.org` fully serve most modules from well-known public hosts such as `github.com`, `golang.org` and `k8s.io`. Anthropic maintains that host list, and `allowed_hosts` has no effect on it.

Any other module, including one pulled in as a dependency, gets less. The proxy hands back only versions it has already cached, and `sum.golang.org` responds with 404, so Go can't record the module in `go.sum`. A version that `go.sum` already contains needs no checksum lookup and avoids that 404.